**When someone clicks "Test setup" for a customer's own S3 bucket, which role does the work, and could it scribble over real data?**

The verify role handles "Test setup" and later checks for a customer-held bucket with Enterprise Frontier Safeguards (EFS) on Claude Platform. In the EFS Amazon S3 Terraform setup file, its policy is named `anthropic-verify`.

It can write and delete only under two probe prefixes, `verify/*` and `safeguards-data/verify/*`. The `ProbeUnderVerifyPrefix` statement gives it these actions there:

```hcl
Action = [
  "s3:PutObject",
  "s3:GetObject",
  "s3:GetObjectVersion",
  "s3:DeleteObject",
  "s3:DeleteObjectVersion",
]
```

It can also list object versions under those two prefixes and read the bucket's configuration. Retained data under prefixes such as `slab/` and `media/` is outside its write and delete scope. The published Terraform is a review copy, and the customer runs only the file from the **Connect storage** dialog box.